A documented support channel for user escalations is something Anthropic recommends that a university put in place before going live with Claude for Education. The channel serves individual users, whose two support paths are self-service in the Claude Help Center and escalation through the university. Anthropic Support, for its part, assists Primary Owners and Owners directly.